**Q: Which estate documents get pulled into a `/pre-meeting` prep doc?**

The ones uploaded within the review window, meaning the timeframe that the review covers, such as quarterly, annual or ad hoc. In Anthropic's Claude for Financial Advisors plugin, the `/pre-meeting` skill directs Claude to the document inventory of the estate platform (Wealth.com is the skill's example) and has it pull the documents uploaded within that window. Each document comes with its type and dates, as the estate platform reports them. This differs from the tax look-back report from the same platform, which is always for the most recent filed tax year, whatever timeframe the review covers.